**Isn't a stream just a series of text chunks?**

In my mental model, the Claude API sends piece after piece of text and then closes. I printed `event.type` in Python and saw names I didn't expect.

**Answer:** A Claude API stream is made of typed events, and text pieces are only part of it. The event types are:

- `message_start`
- `content_block_start`
- `content_block_delta`
- `content_block_stop`
- `message_delta`
- `message_stop`

The three `message_` events concern the message as a whole, and the three `content_block_` events concern a single block within it, such as text or tool use. To watch the raw events go by, pass `stream=True` to `messages.create()`:

```python
for event in client.messages.create(
    model="claude-opus-5-6",
    max_tokens=64000,
    messages=[{"role": "user", "content": "Name three rivers"}],
    stream=True,
):
    print(event.type)
```